Thirty seconds is what it takes to answer five questions before a task begins, in Austin Lau's estimate, whereas discovering the same omissions later burns time and tokens and is a pain to repair. The omissions he had in mind include the time period, the meaning of "good," and edge cases familiar to the user but unknown to Claude. They arise when a user assumes Claude shares what seems obvious. Lau, who leads growth marketing at Anthropic, made this case in June 2026 for prompting Claude Cowork to ask clarifying questions first.